**Q: My tool is set to `always_ask`, yet in auto mode some calls get approved without my `canUseTool` callback firing. What am I missing?**

Check the tool's `destructiveHint` annotation. In the Claude Agent SDK's `auto` or `plan` permission mode, the auto mode classifier can approve some `always_ask` calls in place of your `canUseTool` callback unless the tool sets `destructiveHint: true`. The hint normally defaults to `true`, but an unset `destructiveHint` counts as `false` for `always_ask` calls, so you must set it explicitly. Put it in the fifth argument of the TypeScript `tool()` helper:

```typescript
tool(
  "get_temperature",
  "Get the current temperature at a location",
  { latitude: z.number(), longitude: z.number() },
  async (args) => ({ content: [{ type: "text", text: `...` }] }),
  { annotations: { destructiveHint: true } }
);
```

The `permission_policy` field that sets `always_ask` is TypeScript-only and requires Agent SDK v0.3.301 or later.